At a freight logistics company, an internal assistant gained several new integrations last month. Since then, a routine that looks up table layouts sometimes stalls because the tool can't be located. The routine is an Agent Skill, a set of instructions in a `SKILL.md` file, and it refers to the tool only as `bigquery_schema`.

The missing server prefix is the likely cause. When a Skill names an MCP (Model Context Protocol) tool without its server, Claude might fail to locate it, and this is especially a risk when multiple MCP servers are available. Adding the prefix in the `ServerName:tool_name` format addresses it:

```markdown
Use the BigQuery:bigquery_schema tool to retrieve table schemas.
```

The developer searches the rest of the Skill for bare MCP tool names and prefixes each with its server.